**Specification: a spreadsheet for costing an eval of a Claude app**

Purpose: project the cost of a full eval run from a pilot, the first run of the eval on M cases.

**Sheet 1, pilot rows.** One line per case, copied from the measured `usage` on each result row.

| Column group | Contents |
|---|---|
| App tokens | input and output |
| Judge tokens | input and output, when a model grades the outputs |
| Cache tokens | writes and reads |
| Summary | `min / median / max` per case |

A mean alone is not accepted as the summary, because it hides the spread.

**Sheet 2, rates.** Prices are in $/MTok (dollars per million tokens) and come from the provider that the app runs on. First-party Claude pricing applies to first-party use. For an app on Bedrock, Vertex or another provider, ask the app's owner for that provider's rate card.

| `usage` component | Rate |
|---|---|
| Base input | the model's listed input rate |
| Output | the model's listed output rate |
| Cache write | 1.25× the input rate |
| Cache read | depends on the model, so look it up for the model in use |

No `usage` field is left unpriced.

**Sheet 3, projection.** $C, the cost of one case, is derived from the pilot's median input and output tokens at the Sheet 2 rates. With N cases and R reps (repetitions per case), the total is:

```
N cases × R reps × $C
```

The sheet displays the formula itself along with M, the token range, a low-high range for $C, a low-high range for the total, and the expected minutes. A reviewer can then inspect each assumption instead of trusting a single figure.